On his Windows laptop, Greg, a backend engineer, had three terminal windows running Claude Code for different repositories. When he asked one of them to check his local app in the browser, an error containing `EADDRINUSE` appeared.

That code signals a named pipe conflict, a Windows-specific problem in Claude Code's Chrome integration, the feature that lets Claude control the browser through the Claude in Chrome extension. The conflict arises when another process is already using the same named pipe.

Greg's fix has two parts. He closes any other Claude Code sessions that might be using Chrome, which here could be either of his two extra windows, and he restarts Claude Code in the window where he wants browser access. After that, he can ask Claude to check the app again.